**Our legacy project isn't in Git. I assumed that rules out the Claude Security plugin entirely. True?**

Only partly. A full scan with the Claude Security plugin for Claude Code works in any directory, whether it is under version control or not, so you can still get a vulnerability report for that project.

Two jobs do depend on Git. One is the change scan, which examines only a branch's diff, a pull request's diff, or a single commit. The other is turning findings into patches. Neither job supports other version control systems, so a project that uses a different system, or none, is limited to full scans.